# Troubleshooting: Enable API Key returns 400 or 403

**Symptom.** A request to the Claude API's Enable API Key endpoint, `POST /v1/organizations/api_keys/{api_key_id}/enable`, fails when you try to turn a disabled key back on.

**Where to look.** The HTTP status is not enough to identify the problem, because the four error codes specific to this endpoint share only two statuses. Read the response body and find `error.details.error_code`, the field where the code appears.

| `error.details.error_code` | HTTP status |
|---|---|
| `org_api_key_limit_exceeded` | 400 |
| `workspace_api_key_limit_exceeded` | 400 |
| `api_key_requester_unconfirmed` | 403 |
| `sandbox_egress_restricted` | 403 |

**Status 400 with `org_api_key_limit_exceeded`.** The organization has reached its limit of active API keys.

**Status 400 with `workspace_api_key_limit_exceeded`.** The limit that was reached is the workspace's limit of active API keys. Both limit errors return 400, so the code is what tells you whether the organization or the workspace is full.

**Status 403.** Two codes specific to Enable API Key use this status: `api_key_requester_unconfirmed` and `sandbox_egress_restricted`. Record the exact value from the body so that you know which of the two you received.

**None of the four codes.** Every Claude API method can also return the general HTTP errors, and Enable API Key is no exception. A failure that doesn't match the table may be one of those, so error handling for this call needs a fallback branch as well as branches for the four named codes.